Setting up an outbound proxy rule for a subtitle-translation tool, an engineer has the base address for Claude Models on Google Cloud (Anthropic managed) in front of her. It ends in `/invoke`, and she can't tell how to turn it into the address for sending a chat message to the model.

The rule is simple concatenation: the ordinary Claude API path goes directly after `/invoke`. The Messages API path is `/v1/messages`, so the full endpoint is:

```text
https://claude.googleapis.com/v1/projects/{project}/locations/global/workspaces/{workspace}/invoke/v1/messages
```

She replaces `{project}` with her Google Cloud project ID and `{workspace}` with her workspace ID, which starts with `wrkspc_`. The URL has `/v1/` twice, once before `projects` and once after `invoke`, and both belong there. Other Claude API paths are appended after `/invoke` in the same way.